**SEP-3415: delivery-time re-verification**

Delivery-time authorization in SEP-3415, the Model Context Protocol (MCP) Events extension proposal created 2026-10-05, addresses permissions that change after a subscription exists. The server SHOULD re-verify the subscriber's permissions periodically. When the user's access turns out to be revoked, the server terminates the subscription, using the termination signal that belongs to the subscription's delivery mode (poll, push or webhook). Removal of the user from a Slack channel is the example given for such a revocation.